A purchase request from a UKG customer administrator is the buying route given on one Claude marketplace listing. An organization that is a UKG customer and wants its directory, time-off, pay statement and policy information available in Claude can have its administrator make that request. The product being requested is UKG Anywhere, offered as the UKG Anywhere for Claude plugin.